The default Claude Code managed settings are the settings an organization's members receive when two conditions hold: the organization's managed settings mode is `rbac_groups`, and the member belongs to no RBAC Group in `rbac_group_order`, the organization's RBAC Group order. The beta Claude Code Managed Settings API exposes them at `/v1/organizations/claude_code/managed_settings/rbac_group_default`.